**Loading tools only when they're needed**

*New to this. My help-desk assistant has a lot of tools and most chats use two or three. I currently edit the `tools` array per request, and my Claude API cache hits are poor. Is there a built-in way?*

Use the tool search tool, which loads tools on demand without breaking the prompt cache. Editing definitions in `tools` invalidates the entire cache: tools, system and messages.

Keep a small group of always-loaded tools and cache them by placing `cache_control: {"type": "ephemeral"}` on the last tool in the array. Defer the rest with `defer_loading`, which keeps them out of the prefix. When one is discovered through tool search, its definition arrives as a `tool_reference` block in the conversation history, and the same cache hit can continue across every turn.